**Q: I handle the finance side, so I care less about the infrastructure and more about the numbers. What cost reporting can I pull through Claude with Archera?**

The Archera connector for Claude has a set of capabilities for exploring savings and spend on AWS, Azure and Google Cloud. Archera's listing says you can look at daily savings, costs, premiums, rebates and total cloud spend over any range. Invoices are available too, as are allocation/showback reports. In Archera's pricing, a premium is what it charges on Guaranteed Commitments you choose to buy, and a rebate is what it returns for the unused part of such a commitment if your usage changes.